**Updating a caching cost spreadsheet after switching Claude models**

A spreadsheet built for Claude Opus 5.5 might price prompt caching reads at 5% of the base input price. Pointing the same workload at Claude Fable 5.2 breaks that formula, as reads there cost 2.5% of base input, and no one figure holds across all models. Correct caching rates for the newly chosen model come from the full price list, which Claude Platform publishes on the page called Pricing at https://platform.claude.com/docs/en/about-claude/pricing.